**Q: New to Claude here. If I want help making a PowerPoint deck or an Excel sheet, do I have to build some kind of skill first and tell Claude to use it?**

You don't have to build one. Skills are folders of instructions, scripts, and resources that Claude loads for specialized tasks, and some of them, called Anthropic skills, are created and maintained by Anthropic. They include enhanced document creation for Excel, Word, PowerPoint, and PDF files.

Anthropic skills are available to all users, and Claude invokes them automatically when they are relevant, so you can simply ask for the deck or spreadsheet. Keep in mind that the skills feature requires code execution to be enabled.